A Claude API workload whose output tokens are mostly thinking can be made faster by having the model think less, at a direct cost in capability. The most drastic route is no thinking at all, known as thinking off. The milder route is a lower effort setting, applied message by message if some turns differ from others. Whichever is tried, measure two things: how long a typical task takes and how long the slowest tasks take.